**Q: Does everything in Claude work the same once CMEK is on?**

No. When an organization uses customer-managed encryption keys (CMEK), meaning its own encryption keys, some features are off and some are changed. The list of affected features is on the page titled "What CMEK covers on Claude Enterprise."

The Claude changelog pointed readers to that page when it announced that Unified Claude now works with CMEK, an announcement meant for eligible organizations that have set up CMEK. To find out whether a particular feature is turned off or altered under your own keys, check it against "What CMEK covers on Claude Enterprise."